**Q: If I chart Claude model tiers against effort settings, where in the table should the cheapest passing option turn up?**

Build the table with model tiers as rows, ordered by capability, and effort notches as columns, running from low to high. Before running anything, pre-register a quality floor: the minimum eval score you'll accept, fixed in advance. The cells that clear the floor form a region in the upper right of the grid. The cheapest acceptable cell sits near the lower-left boundary of that region. A staircase walk, the search method used in a Claude API cost reduction, follows that boundary instead of testing every model and effort combination.